The `/legal-clinic:draft` skill, which Anthropic publishes for law school clinics in its claude-for-legal repository, ends its output with a citation to ABA Formal Opinion 512 (2024). The skill summarizes the opinion this way: "generative AI use requires competence, supervision, and verification." It then describes its own draft as designed to be supervised and verified, and as not designed to be trusted without those steps.